**Q: I heard Claude Cowork sees images more sharply than the regular claude.ai chat. Do I need it to check five banners?**

No. High-resolution image reading is a property of the Claude Opus 5.5 model, not of Claude Cowork. A claude.ai chat with Opus 5.5 selected gives the same reading quality on a handful of uploads, so five banners are fine there. Claude Cowork becomes the right choice at folder scale. It gives the model the entire folder, with assets and reference documents together, plus the working context to process something like 200 files in one task. It also lets you schedule the audit to run again.